My understanding is that when Claude changes a spreadsheet in Claude Sheets, it marks what it touched so I don't have to hunt for the edits. Is that right?

Yes, that is how Anthropic described Claude Sheets, the spreadsheet beta in Claude that it announced on November 10, 2026. Claude makes its edits in the cells of the sheet itself, and it outlines each change. The purpose of the outlines is to let you follow what Claude did. If Claude edits several cells in a hiring budget, for example, each of those changes is outlined for you to see.